**Preserved thinking and the prompt cache**

Preserved thinking and prompt caching call for very nearly the same discipline in a Claude API harness. On preserved-thinking models such as Claude Fable 5.1, Opus 5.5 and Claude Haiku 5.5, editing already-sent content invalidates the `thinking` blocks that follow, and most such edits also restart the prompt cache. Fixing a preserved-thinking break therefore usually shows up in cache-hit numbers too. A harness that is already append-only for caching, adding new content without changing what was sent, pays nothing extra for preserved thinking.